"What does this tool think a good email is?" asked the director of an animal shelter, when a volunteer proposed letting software draft the adoption newsletter. She wanted to know the standard behind the drafts before agreeing.

Migma, an email marketing plugin for Claude, answers this in its listing on the Claude marketplace. It says that every email is built on six principles, which it describes as research-backed:

1. Personalization
2. Tone
3. Visuals
4. Emotion
5. Values
6. Clarity

The claim is Migma's own, and it covers every email that the plugin creates. The director can use the six as her review list: when a draft newsletter appears as a preview in the conversation, she reads it against each principle and asks for changes in plain language.